**`BetaComputerTypeInput` and `BetaComputerKeyInput`**

`BetaComputerTypeInput` and `BetaComputerKeyInput` are the input types for the keyboard tools `type` and `key` in the beta computer toolset of Anthropic's TypeScript SDK. The first carries the text to type in `input.text` and goes to the method `type_`, which is the TypeScript spelling of the `type` tool. The second goes to `key`, where a driver can pass `input.text` on and fall back to one press when `input.repeat` is absent.

```typescript
protected override async key(
  ctx: BetaToolsetCallContext,
  input: BetaComputerKeyInput
): Promise<void> {
  await this.display.press(input.text, input.repeat ?? 1);
}
```

`display` is your own desktop wrapper. A `BetaAbstractComputerToolset20260801` subclass with these tools needs a `confirm` callback unless `configs` turns them off.